An undocumented Claude Code error, or one that remains after you apply its suggested fix, may match a problem that is already known. To see whether someone has filed an issue about it, search GitHub at https://github.com/anthropics/claude-code/issues. To learn whether an incident is currently active, check the status page at status.claude.com.